**The primary release manager's role in MCP hard-freeze exceptions**

The primary release manager coordinates every exception during hard freeze, the locked final month before a Model Context Protocol (MCP) specification release. Under SEP-3398, a process proposal accepted 2026-10-14, each exception uses the normal pull request (PR) workflow. The documentation covers the qualifying defect, why it cannot wait, the smallest proposed correction, and its effect on SDKs and release artifacts. The primary then opens a recorded vote on the corrective PR to the full Core Maintainer group. A separate SEP proposal, SEP sponsor, or meeting presentation is not required.